# `structured.to_string()` as a fallback payload

`structured.to_string()` serializes an MCP tool result's `structured_content` so it can be sent to Claude as text. The Rust client in the Model Context Protocol (MCP) "Build an MCP client" tutorial, docs version 2026-07-28, calls it when a result has no text blocks. A structured result SHOULD also include serialized JSON in a text block, but that is only a SHOULD, so the client cannot count on it and serializes the data itself instead of sending an empty result.

```rust
if payload.is_empty() {
    if let Some(structured) = &tool_result.structured_content {
        payload = structured.to_string();
    }
}
```